**Q: I thought connecting an MCP server to Claude was all or nothing, meaning every tool on it or none. Is there finer control?**

A: There is. In the MCP connector for the Messages API (beta flag `mcp-client-2025-11-20`), the `mcp_toolset` entry in `tools` takes two optional fields. `default_config` sets defaults that apply to all of the server's tools, and `configs` holds overrides for individual tools, keyed by tool name.

Allowlist mode starts by turning everything off by default:

```json
{"type": "mcp_toolset", "mcp_server_name": "example-mcp", "default_config": {"enabled": false}}
```

You then add an override in `configs` under the name of each tool that Claude should have. As always with the connector, `mcp_server_name` must match a `name` in `mcp_servers`.